**Q: My org's private repos aren't showing in Claude, and we use SSO. I've disconnected and reconnected GitHub in Claude's settings twice already. Should I try once more?**

Another attempt won't help. Disconnecting and reconnecting GitHub in your Claude settings doesn't fix this problem, because a fresh connection doesn't automatically authorize organizations that require single sign-on (SSO). The authorization is a separate step that each user completes on GitHub.

Visit github.com/settings/applications, open the **Claude** entry, and click "Grant" beside your organization under **Organization access**. If the button says "Request" instead, you can't authorize the app yourself, and a GitHub organization admin has to approve your request from the organization's OAuth application policy settings.